**The Python SDK lists our organization webhooks fine, but my hand-rolled HTTP client gets 404 for the same call. I'd expect an auth or header problem to look different.**

For organization webhooks on the Claude API, both problems show up as `404`. The feature is in beta, and every request must send its beta header. The SDK and the CLI add it for you, while your own client has to set it:

```
GET /v1/organizations/webhooks
anthropic-beta: webhooks-2026-10-07
```

A `404` also results from a kind of credential these requests don't accept. The accepted kinds are an Admin API key, an access token with the `org:admin` scope, and a personal or service account key scoped to the organization. Check that both clients use the same credential.